`tool_addition` and `tool_removal` blocks change a Claude API conversation's tools partway through, and `role: "system"` messages can add text instructions the same way. When either kind sat inside the messages summarized by on-demand compaction (beta `compact-2026-09-04`), it stops applying at adoption, the request that first puts the `compaction` block at the head of the history. The developer has to re-declare what should still hold. Tool changes have one exception: they carry over when the block includes a `tool_changes` field. That exception does not extend to text instructions.